**Tired of guessing at prompt edits. Where do I begin?**

*I keep nudging my Claude-powered app by hand and rerunning my eval with no real process. A colleague mentioned a slash command for this, but I forgot its name.*

The command is `/claude-api hillclimb`. It opens the hill-climbing workflow, which improves a Claude-powered app in repeated rounds against a fixed eval. Every round runs the eval, reads the failures, changes something in the codebase and measures again. Your situation fits, because the workflow expects that you already have a way to measure the app. It begins with prerequisite steps and a plan that you sign off on before the loop starts.